**Decision guide: getting answers out of the Claude Enterprise security center**

The security center in Claude Enterprise Organization settings lets security and IT teams, along with Claude Owners, review in one place how settings for chats, Claude Cowork, and Claude Code compare with what Anthropic recommends. Each item it evaluates is called a control. The right way to use it depends on the question.

**"Are our results improving, and what is different lately?"** Look at the page itself. Trends over time show how results have moved, and markers identify controls that were recently added or whose value recently changed.

**"How are our members using Claude?"** Use the adoption and activity figures, which appear beside the controls.

**"What does a given custom role permit?"** The roles and connectors information shows what each custom role allows across connectors and Claude features. Keep in mind that custom roles apply only to members whose role type is Custom.

**"How do we hand results to auditors?"** Select "Download report" in a web browser and save it as a PDF. It distinguishes controls checked automatically from those an Owner confirmed. It isn't a security certification.

**"How do we get this data into our security tools?"** Read it programmatically. This route is available when Compliance API is enabled.

**"How do we notice a status change?"** Watch the organization's activity feed. An event is sent there when a control's status changes.